Withholding AI from employees resembles a hypothetical company refusing to hand out Excel, according to a comparison made at "The Briefing: Enterprise Agents," an Anthropic event. In the imagined case, the organization doubts that its people know enough math and stats to analyze data, so it provides no Excel at all. Neither policy would lead to success over the long term, argued Seth Hain, who is SVP of R&D at the healthcare technology company Epic.